**The spend limit increase requests resource**

Spend limit increase requests are one of two spend limit resources in the Claude Enterprise Admin API, a public beta for Enterprise plans with usage credits enabled. The resource has four endpoints:

```
GET  /v1/organizations/spend_limit_increase_requests
GET  /v1/organizations/spend_limit_increase_requests/{id}
POST /v1/organizations/spend_limit_increase_requests/{id}/approve
POST /v1/organizations/spend_limit_increase_requests/{id}/deny
```

Administrators use them to list members' requests for a higher usage credit limit, along with the context needed to decide, and to approve or deny each one.